How many people are locked out of Claude tells a Ping Identity admin where to look. A couple of affected users suggests an account-specific issue: open the person at Identities → Users → [User] in PingOne to set Username against Email, or, for PingFederate with LDAP, read their directory record for `mail`, `userPrincipalName`, `sAMAccountName` and other adapter-mapped attributes. The same format difference across most or all provisioned users marks a systemic SSO/SCIM email mismatch, corrected in the IdP's SCIM attribute mapping. This applies to Enterprise and Console organizations using SCIM.